**Q: If I set "Dynamic workflow size" to small in Claude Code, that puts a hard limit on how many agents a workflow can spawn, correct?**

No. The setting, added to `/config` in Claude Code 2.1.202, is an advisory guideline, not an enforced cap. It controls how large Claude generally makes dynamic workflows, with small, medium and large agent counts as the choices.

To see what a workflow run did, you can use telemetry. Version 2.1.202 also added two OpenTelemetry (OTel) attributes, `workflow.run_id` and `workflow.name`, to the telemetry emitted by workflow-spawned agents. With them, a workflow run's activity can be reconstructed from OTel data.